An OAuth client for signing in with Claude, currently in beta, has a short list of protocol options: one response type, one response mode, one code challenge method and two grant types. The values, with the discovery document field that advertises each, are:

| Value | Field |
| --- | --- |
| `code` | `response_types_supported` |
| `query` | `response_modes_supported` |
| `S256` | `code_challenge_methods_supported` |
| `authorization_code`, `refresh_token` | `grant_types_supported` |
| `true` | `authorization_response_iss_parameter_supported` |